Priya, a backend developer, opens Claude Code every morning and pastes in the same two things: which files have changed and what is left on her to-do list. She wants Claude to know both before she types anything.

A SessionStart hook handles this. A hook is a custom command that Claude Code runs automatically on an event, and SessionStart fires when a session starts or resumes. The command's stdout automatically becomes conversation context.

```json
{
  "hooks": {
    "SessionStart": [
      {
        "hooks": [
          {
            "type": "command",
            "command": "git status --short && echo '---' && cat TODO.md"
          }
        ]
      }
    ]
  }
}
```

With this in her settings file, each session opens with Claude aware of her git status and TODO list. The same event suits the current git branch and recent commits, a sprint backlog, or environment-specific configuration details.